Ken, a staff engineer, has muted every digest he ever subscribed to. They ran long, listed things he could do nothing about, and sometimes asked him to review a pull request that had already been merged.

Three run steps of the Daily brief quickstart in anthropics/claude-quickstarts bear on those complaints. They are written in the agent's instruction file, `agents/daily-brief/agent.md`. The file tells the agent that an item earns a line only if the user would act on it today. It tells the agent to verify every item against its live source, in Slack or GitHub, just before posting. And it tells the agent to write the brief inside the length cap, with one line for gaps. Ken sets that cap himself in `preferences.md`, along with his channel IDs, repositories and destination channel.